**The `"async_launched"` variant of `AgentOutput`**

`"async_launched"` is the `status` value that the TypeScript Agent SDK's `AgentOutput`, the output of the `Agent` subagent tool, uses for background tasks. This variant requires `agentId`, `description`, `prompt` and `outputFile`. Four more fields are optional: `isAsync`, `resolvedModel`, `modelsUsed` and `canReadOutputFile`.

```typescript
{
  status: "async_launched";
  isAsync?: true;
  agentId: string;
  description: string;
  resolvedModel?: string;
  modelsUsed?: string[];
  prompt: string;
  outputFile: string;
  canReadOutputFile?: boolean;
}
```